**Shell safety in validate-plugins**

The `validate-plugins` action in anthropics/claude-plugins-community re-validates all contributor-controlled values (`url`, `repo`, `sha`, `path`) with `assert_safe_*` helpers immediately before shell use. This happens in addition to its invariant checks on the Claude plugin marketplace file. Every interpolation is double-quoted, and all git invocations use `--` end-of-options markers. The workflow that consumes the action should set read-only contents permission:

```yaml
    permissions:
      contents: read
```